**Two groups work with our agents on Claude Models on Google Cloud (Anthropic managed): builders who create and edit them, and reviewers who go through past versions. How should I split the roles?**

Give reviewers `roles/claude.viewer` (Claude Viewer) and builders `roles/claude.user` (Claude User), granted on the Google Cloud project. Reading versions with `GET /v1/agents/{agent_id}/versions` needs the IAM permission `agents.get`, which the Admin, User and Viewer roles all hold.

Builders need two more permissions. Creating an agent with `POST /v1/agents` requires `agents.create`, and updating one with `POST /v1/agents/{agent_id}` requires `agents.update`. Only `roles/claude.user` and `roles/claude.admin` include them, so a reviewer's edit attempt returns HTTP 403. Viewer reaches beyond agents, though: it can also read every session's full event history.